**Anatomy of a triage reference in Anthropic's On-Call Kit**

The On-Call Kit, published in the GitHub repository anthropics/oncall-kit, puts Claude in a team's incident channel to post a first-pass diagnosis when an alert fires, after which a human decides what to do. The file `skills/triage/references/merge-queue.md` is a worked example of a triage reference for merge-queue problems. Its content is fictional, set in the kit's made-up webshop-CI universe. A team's real version is drafted by the Mine phase of `oncall-setup` from that team's own incident history, and a team whose on-call does not have this failure class is told to delete the file.

Every such reference has five parts: Symptoms, First checks, Correlation table, Known causes and Escalation.

The Symptoms part of the merge-queue example describes four ways trouble shows itself:

- Pull requests (PRs) are stuck and queue depth, the number of PRs waiting, is growing.
- The queue moves slowly, with wait time elevated and throughput roughly normal.
- The queue is empty, yet merges still do not land on the target branch.
- A single PR cycles, being evicted and re-queued repeatedly.

The Correlation table pairs observations with their usual meaning, and each row carries provenance: a count of how often the pattern was seen and the incident IDs behind it. One row in the example cites "seen 3×: INC-104, INC-116, INC-126", while a weakly supported row reads "seen 1×, unverified: INC-119". These IDs are fictional like the rest of the file.

Known causes is a single instruction in the example: check `lessons.md` for entries tagged `#merge-queue` before theorizing.